An agent built on Claude Opus 5.6, Sonnet 5.6, Fable 5.2, or Mythos 5.2 that controls a browser or desktop with the Python or TypeScript SDK classes needs a different model before it moves to Amazon Bedrock, because those four aren't listed there. Ten choices remain: Claude Opus 5.5, 5, and 4.8; Claude Sonnet 5.5 and 5; Claude Fable 5.1 and 5; Claude Mythos 5.1 and 5; and Claude Haiku 5.5. With these, Bedrock's Messages API offers the browser and computer use SDK toolsets as a beta.